**I want a few fields out of an `ant` response without piping to jq. And on a list, does the filter see the whole response or each row?**

Use the global `--transform` flag of the Anthropic CLI (`ant`). It applies a GJSON path, an expression for selecting fields from JSON, to the response. On list endpoints the path runs against each item:

```sh
ant beta:agents list --transform '{id,name,model}' --format jsonl
```

That command picks `id`, `name` and `model` from every agent, so the path is written relative to a single agent. To run the path against the whole page, combine `--transform` with `--format raw`.

At a terminal, give list commands an explicit format, since without one they open the interactive `explore` interface, which ignores `--transform` on lists.